Overshoot on Claude Platform on AWS is usage that goes beyond the usage tier's monthly spend cap, or beyond a spend limit that you set, before requests begin to fail. It can occur because spend, which is computed at list prices, may need about 2 hours to reflect recent usage. You are billed for the overshoot.